"Start over", "Continue in browser", and "Log in" are the buttons in the Claude pane that restart sign-in to Claude for Outlook after an upgrade from the Free plan, which does not include the add-in. Select "Start over" if the sign-in code expired, "Continue in browser" if the code still shows, or "Log in". In new Outlook on Windows, "Continue in browser" reads "Continue in a new window".